Every pull request for a garden-center plant-care assistant gets its own preview address, and a tester also opens builds from a tablet at `http://192.168.1.20/callback`. The team wants the "link your Claude organization" flow to finish on all of them.

Claude Platform OAuth, a Beta Service whose behavior can change, limits where an approval can return. An app can register up to 10 redirect URIs, so one entry per preview build soon runs out of room. Each URI must use HTTPS and must not contain a fragment, the part that begins with `#`. HTTP is permitted only for local-development URIs on `localhost`, `127.0.0.1`, or `[::1]`, which excludes the tablet's network address.

A set that follows the rules could look like this:

```
https://app.example.com/callback
https://staging.example.com/callback
http://127.0.0.1:8080/callback
```

The tablet test then goes through the HTTPS staging address.